**How Balyasny Asset Management tests a new model**

Balyasny Asset Management (BAM) is a global, multi-strategy investment firm with roughly $38 billion in assets under management and roughly 2,000 investment professionals and staff. In an interview that Anthropic published on September 17, 2026, Chief AI Officer Charlie Flanagan described the evaluation system the firm applied to Claude Fable 5.

The system rests on an investment BAM made years ago. New models are run against thousands of real-world financial tasks in equities, macro and commodities, each with a verifiable outcome. The firm does not rely on general benchmarks or isolated demonstrations. Flanagan said this lets BAM make data-driven decisions on model choice and routing, and he thinks all enterprises should invest in it.

Testing happens at two levels. The model is examined alone, and also inside BAM's agentic environment with the tools, files and requirements that the firm's users have. Evaluators ask whether it can plan, pick and use the right tools, find and analyze evidence, recover from errors, check intermediate results and produce a grounded deliverable. They also look for numerical errors, missed coverage, unsupported conclusions and retrieval problems.

On the relevant subset, across thousands of tasks, Flanagan reported 89.4% for Claude Fable 5 against 86.1% for the prior production model. It stood out most in complex planning, analysis and agentic execution.

One result was treated at first as a possible fault in the evaluation itself. Fable 5 completed a set of economics problems that no model BAM had tested had ever completed successfully. The team reran the evaluation, independently checked the task and scoring logic, and reviewed the result with Anthropic before concluding that the improvement was real.